A "re-render to now" later in an incident is cheap when the inputs of the chart were kept. For that reason Claude stores the render script and the data tables next to each saved PNG, with a scratch directory being fine for the purpose. The instruction is one of the rules for every chart in the charts reference of Anthropic's claude-tag-oncall plugin.